**Keep the wait tool entry on every request with `tools`**

The wait tool entry (type `wait_20261101`) is mandatory on any Claude API request whose `messages` contain a running result (`"status": "running"`) or a late result (a later `tool_result` for such a call). The requirement persists after every async call has ended. Adding the entry partway through changes `tools`, which affects prompt caching and preserved thinking. Include it in the conversation's first request and in each later request that sends `tools`. Async tools need a model that supports them.